**How to interpret an empty `input_transformations` array**

The beta header `thinking-binding-controls-2026-08-01` makes Claude API responses include `input_transformations`. The array relates to the prefix check, in which the API verifies that `system`, `tools` and earlier messages are unchanged since a model with preserved thinking produced each returned thinking block. What emptiness tells you depends on the situation.

**On a first turn.** There is no thinking to send back yet, so the array is empty. In the Python SDK with Claude Opus 5.6:

```python
response = client.beta.messages.create(
    model="claude-opus-5-6",
    max_tokens=16000,
    thinking={
        "type": "adaptive",
        "block_binding": {"prefix_mismatch_behavior": "drop_block"},
    },
    messages=[{"role": "user", "content": "Is 221 a prime number?"}],
    betas=["thinking-binding-controls-2026-08-01"],
)
print(len(response.input_transformations or []))
```

This prints 0 and says nothing about later turns.

**In a deliberate test.** Claude Fable 5.1, Claude Opus 5.5, Claude Sonnet 5.5 and Claude Haiku 5.5 may or may not return an error after a failed check. To see which case a request gets, you change `system` in a conversation, then resend it to the same model with the header and `prefix_mismatch_behavior` unset. A 400 error reading `bound to a different conversation` or a 200 with `thinking_mismatch_allowed` entries is a real answer, for that request only. A 200 with an empty array means no block failed and the test revealed nothing; check that the conversation includes a thinking block from that model.

**In production logs.** On those four models, failing blocks can reach Claude with no error when the setting is unset. Send the header, leave the setting unset and log the array from every response; the header doesn't alter what the model receives. The responses to investigate are those with `thinking_mismatch_allowed` entries.